Clearing her manager's backlog of forwarded messages in her own inbox, an executive assistant highlights a dozen emails at once with Claude for Outlook open. Two of them carry a restricted tag, yet Claude mentions their subject lines. She had expected those two to be completely invisible.

Her company uses sensitivity label blocking, an Enterprise plan feature in which Owners and Primary Owners choose Microsoft Purview labels that Claude does not work with. Opening one blocked email shows "Claude is unavailable for this email," and lists and searches leave blocked email out. Multiple selection is an exception: when a user selects several emails, Claude can see the subjects of everything selected, blocked ones included. To keep a blocked email's subject away from Claude, she should leave that email out of the selection.